**Q: Apostrophe in my search value breaks the SOQL string. How do I escape it in Salesforce?**

Put a backslash in front of it. The Salesforce API reference in the salesforce plugin of Anthropic's claude-tag-plugins repository names four characters to escape inside SOQL string literals. A single quote `'` is written `\'`, and a backslash `\` is doubled as `\\`. A percent sign `%` is written `\%`, and an underscore `_` is written `\_`.

For example, matching an account whose name contains an apostrophe looks like this:

```
SELECT Id FROM Account WHERE Name = 'Acme\'s'
```